**Discovery hold sub-categories in `/legal-response`**

Discovery Holds, also called litigation holds, are the second response category in the `/legal-response` skill of Anthropic's Legal Productivity Plugin. A hold tells custodians, the people who need to preserve material, what they must keep. The skill splits the category into four sub-categories: initial hold notice to custodians, hold reminder or periodic reaffirmation, hold modification (scope change), and hold release.